Before shipping a typing effect in a brewery's tasting-notes generator, the lead developer wants to know whether choosing another model would make the capability generally available. The prototype uses `claude-sonnet-5-6`, and `claude-opus-5-6` is the alternative.

Switching would change nothing about status. The capability is event deltas in Claude Managed Agents, which let a client render the agent's reply incrementally while the model is still producing it. Event deltas are in beta on every model, those two included, and they require the beta header `managed-agents-2026-04-01`. Beta headers give access to experimental features before they become part of the standard API.

In practice, the generator sends that header with its requests and adds `event_deltas[]` with the value `agent.message` to each stream connection that should receive previews. In the Python SDK, the call sits in the beta namespace: `client.beta.sessions.events.stream(session.id, event_deltas=["agent.message"])`.